**Does the TypeScript google-cloud-sdk package propagate trace context on requests, or only create spans?**

It does both. The OpenTelemetry support that arrived in version 0.1.0 (2026-10-14) of the google-cloud-sdk package, part of Anthropic's TypeScript SDK, also gave requests trace context headers. Those headers come from the global propagator, the OpenTelemetry component that writes trace context into outgoing requests. Span creation in the same release relied on the app having registered a global tracer provider, with the spans exported alongside the app's other traces. If you don't want the headers, disable the tracing feature: either give the client `openTelemetry: false` or set `ANTHROPIC_OPEN_TELEMETRY=false`.